**Q: Is there a real example of Greptile holding its ground when a developer disagreed with a finding?**

Anthropic's case study gives one from PhysicsNeMo, an NVIDIA open-source repository. Greptile's code review agent, built on the Claude Agent SDK, flagged a precision calculation bug there, and the engineer disputed it at first. The agent answered with more evidence: comparisons to similar functions across the codebase and the relevant git history. The engineer then acknowledged that the catch was correct. The case study presents the episode as the kind of multi-step investigation, with findings defended by evidence, that an agentic architecture enables.